A property manager types, "Tell me right away when my landlord client sends something urgent, and star it." That sentence has to become a precise specification before any code is written.

The listener-creator skill in Anthropic's Email Agent Demo tells Claude to begin by parsing the request for four things:

- **Event type**: what triggers the listener, the TypeScript file that reacts to email events
- **Filter conditions**: which emails or events match (sender, subject keywords, time-based)
- **Actions**: what should happen (notify, archive, star, mark as read, add label)
- **Priority**: how urgent it is (high, normal or low)

Her request maps onto all four. The event is `email_received`, the filter is the client's sender address, the actions are notify and star, and "right away" points to high priority.